**After archiving a dream in Claude Managed Agents, will its status read "archived"? And can I undo it?**

No on both counts. Archiving a dream (the research preview job that reorganizes a memory store) sets its `archived_at` field and leaves `status` alone, so a `completed` dream still reads `completed`. There is no unarchive operation. The Python SDK call is:

```python
client.beta.dreams.archive(dream.id)
```

It works only on a dream in a terminal state: `completed`, `failed` or `canceled`. On a `pending` or `running` dream it returns 400, so cancel that dream first and archive it afterward. Repeating the call on a dream that is already archived is an idempotent no-op. To detect archived dreams in your code, check `archived_at` rather than `status`.